Aiko logs her piano practice on an iPhone tile that Claude made for her, and she has a long streak going. She added the same tile to her iPad and found none of her entries there.

Custom widgets in Claude for iOS (in beta on Pro, Max, and Ultra) work this way. Counts, streaks, lists, and anything else a person enters are saved on the device where they were entered. They don't sync to another device, and they aren't included in the device's backups. For one continuous streak, Aiko should log her practice on a single device, and she shouldn't expect a backup to restore it.

Local storage doesn't mean entries never leave the phone. A widget can send them to a site she allowed, a connected app, or Claude.